**What `opus` and `sonnet` resolve to in Claude Code**

The `opus` alias in Claude Code gives Opus 5.6, and the `sonnet` alias gives Sonnet 5.6, on the Anthropic API, Claude Platform on AWS, Claude Models on Google Cloud (Anthropic managed), Amazon Bedrock, Google Cloud's Agent Platform and Microsoft Foundry. In Claude apps gateway sessions, the gateway decides both. Some cases yield an earlier version, such as organization restrictions. Use Claude Code v2.1.354 or later with these two models, and upgrade with:

```bash
claude update
```